The text `re-run with <host> listed` is stored as `re-run with host listed` in an Anthropic Sandbox Runtime violation line, because angle brackets are stripped. The same cleanup collapses every run of control or invisible characters into a single space, trims both ends, and keeps at most 500 UTF-16 code units. Text that ends up empty is replaced by `user denied`. For these reasons the README advises a single line of plain text for the `reason` that an ask callback returns in `{ allow: false, reason: '...' }`.